Persona documents, opportunity maps and research presentations are artifacts that Claude is instructed to offer after delivering a research synthesis. It should also propose follow-up research plans for questions left open and a draft of what the findings imply for the roadmap, and it should check whether any finding needs added detail or another framing. These closing moves are step 5 of the synthesize-research skill in the product-management plugin from anthropics/knowledge-work-plugins.